An estimator has to price a new part with only a drawing to go on. She has timed the setups on the lathes, but her figure for the saw is a guess, and she isn't sure she should give it.

She should, with a label. In Anthropic's Claude for Manufacturing plugin, the machining data gathered in group 7 of the onboarding interview feeds the hours ladder of the `quote-build` skill, used when a part has no current routing. Each machine class, such as saws, 3-axis mills or lathes, is recorded with its work centers, cell, setup hours and tool-change minutes.

The skill tells Claude to ask whether each figure was measured or is a best guess, and to record `measured` or `assumed`. Her saw figure would be `assumed`. It is still used, and it is named whenever it drives a variance.